**I heard Claude Code filters what subagents send back. Does it censor or rewrite their reports?**

No. Claude Code does scan every subagent's final report before Claude reads it, but the scan never deletes text and never rewords it. It makes only two kinds of change: inserting backslashes into text that imitates Claude Code's own output, and adding a marker line at the top of the report.

The scan exists because a subagent may have read files, web pages, or command output that you never reviewed yourself. Text from those places can contain instructions aimed at the main conversation, and the final report is how such text would reach Claude.